Enterprise Frontier Safeguards (EFS) from Anthropic is available on the Claude Platform, Claude Platform on AWS, Amazon Bedrock and Claude on Google Cloud. At the public beta launch, Anthropic said that support in Microsoft Foundry was coming soon. When a customer uses EFS through Amazon Bedrock or through Claude on Google Cloud (Google Managed), the cloud provider operates it, and the end-to-end data flow stays within that cloud's boundary.